One stable link lets a team keep seeing a project's latest status without a new address after each update. That link holds because a refresh collects live state again and redeploys to the URL already in use, with a report limited to the changes since the previous render. A config kept for each project on the user's own machine sits behind every such artifact. The Claude plugin that works this way is Project Artifact.